Sana blocked a shared build folder from sandboxed commands in the admin console. On a signed-in developer's Linux workstation, a sandboxed command in Claude Code reads files from it anyway.

Two things in the computer's managed settings can explain this. First, `sandbox.filesystem.allowRead` persists under the Enterprise Admin Console: sandboxed commands can read the paths in that list even if the console settings deny them. Second, on Linux, sandboxed commands can also read the folder of an `Edit` allow rule on the computer if the console's `sandbox.filesystem.denyRead` names that folder or a folder that contains it.

A console denial alone doesn't close these paths. Sana should look through the workstation's managed settings for the build folder in `sandbox.filesystem.allowRead` and in any `Edit` allow rule.